**What Claude Haiku 5.5 is for**

Anthropic released Claude Haiku 5.5 on October 7, 2026, and the Claude API serves it under the model ID `claude-haiku-5-5`. Its design target is work that arrives in large volumes and cannot tolerate much delay. Four kinds of task illustrate that target: classification (assigning a label to an input), extraction (pulling specific fields out of text), routing (deciding where a request should go next), and subagent tasks, where the model handles one piece of a larger agent's job.